"Deploy 14:31, p99 moves 14:33" is the kind of statement an agent is expected to produce early in incident triage in Anthropic's "Ship Your First Managed Agent" workshop: an explicit time gap between a deploy and a metric change. To get it, the agent compares deploy timestamps with `p99_latency_ms` and `error_rate` for whichever service was paged. That comparison is the second step in the order of operations of the `incident-triage-runbook` skill, found in the anthropics/cwc-workshops repository on GitHub.